**A user's queues and recordings in the Zoom Contact Center API**

`listUserQueues` lists the queues of one Zoom Contact Center user with a GET request. `BatchOptInOrOutUserQueues` uses PATCH on a differently named path, `opt_in_out_queues`, to batch opt that user in to or out of queues. Recordings have a single path per user: `listUserRecordings` lists them with GET, and `deleteUserRecordings` deletes them with DELETE. All four are under the Users tag.

```
GET    /contact_center/users/{userId}/queues
PATCH  /contact_center/users/{userId}/opt_in_out_queues
GET    /contact_center/users/{userId}/recordings
DELETE /contact_center/users/{userId}/recordings
```